**Q: Am I right that when Schwab shows a holding period as a number of days, the lot is short-term? And how are the other values formatted?**

Yes. A holding period comes back either as a number of days, which means the lot is short-term, or as a label meaning long-term.

The Schwab read rules in Anthropic's Claude for Financial Advisors plugin tell Claude to carry values in the form Schwab gives them and to say what the form means. Amounts come back as numbers. The day change comes back as text, such as `+$8.84(0.77%)`, and is carried as given. An amount in parentheses with no sign is a loss or a negative amount, which Claude carries as given and marks as a loss.